**A 400 error from a `fallbacks` list, or a refusal that never reroutes**

Sending a list of fallback models and getting a 400 error, or setting `fallbacks: "default"` and seeing the refusal stand, is expected behavior for one Claude model. That model offers neither server-side fallback nor fallback credit, and no model is permitted as its fallback. Retrying its refused request yourself means paying full price to write the cache on the model that receives the retry. The model in question is Claude Haiku 5.5.